An IT operations lead named Marcus is about to store a credential on the server that will collect admin events from Claude for Government. He has two questions before he starts: must someone switch the feed on for his organization, and what damage could a stolen credential do to its settings?

The feed comes from the Claude for Government Compliance API, an HTTP endpoint that returns audit events such as sign-ins and role changes. It is available to every Claude for Government organization by default, so Marcus can move straight to creating a key. The API is also read-only, which means that a compromised Compliance API key cannot change anything in the organization. If the key on his server is ever exposed, Marcus revokes it on the page where it was created.